An empty page from a filtered plugin listing in a Claude Enterprise organization can mean that the ID was wrong. The Plugins API does not return an error when the marketplace or member named in the request matches nothing in the organization. The parameters in question are `marketplace_id` and `owner_user_id` (prefixed `user_`, and still usable for a departed member) on `GET /v1/organizations/plugins`. They are ANDed with the other filters: `owner_type` (`organization` or `user`) and the RFC 3339 time bounds `created_at[gte]`, `created_at[gt]`, `created_at[lte]`, and `created_at[lt]`.